Claude has a specific place in the teaching model that Jeff Rubin said he is trying to build at Syracuse University. Professors lecture and then put out a case study challenge based on the material. As students respond, Claude assesses where each one is and gives tailored feedback. All of it feeds back into learning analytics, giving the professor a real picture of where students stand. Rubin noted that the picture changes every class, since a student might struggle with one topic and excel at the next.